`/Volumes/` on macOS is the location whose network mounts Claude Desktop on third-party (3P) treats as local folders. A share mounted at a path such as `/Volumes/Shared/Projects` is therefore handled like a local folder when a user attaches it as a workspace folder, meaning a folder in which the agent can read, create, and modify files. This treatment is specific to macOS, since network drives on Windows follow their own rules.